**`U+` codes in displayed and copied text**

`U+` codes that turn up in Claude Code's display, and in text copied out of it, stand for invisible characters. The behavior dates from version 2.1.353, released December 18, 2026, and did not apply on third-party providers. Because copying carries the codes along, a user may want them gone. The setting for that is `CLAUDE_CODE_SHOW_HIDDEN_CHARACTERS=0`.